**Letting Claude reach your database, API or business logic**

Suppose an agent built with the Claude Agent SDK has to look up rows in your database, query an outside API, or apply rules specific to your domain. You can write that capability as your own function and let Claude call it in the middle of a conversation. The SDK exposes such functions to Claude through its in-process MCP (Model Context Protocol) server, and the feature is called custom tools.